A computer science student named Hana has written a function that fetches the weather and wants Claude to use it through the Claude API. Her notes about the function are one loose paragraph, and she is unsure which pieces belong in a proper definition.

A complete tool specification for the Claude API has three main parts. The `name` is a clear, descriptive label such as "get_weather". The `description` says what the tool does, when to use it, and what it returns. The `input_schema` is the actual JSON schema that describes the function's arguments. Hana splits her paragraph across the three parts in Python:

```python
get_weather_schema = {
    "name": "get_weather",
    "description": "Gets the weather for a location. Use it when a user asks about the weather somewhere. Returns the conditions as text.",
    "input_schema": {
        "type": "object",
        "properties": {
            "location": {"type": "string", "description": "The place to get the weather for."}
        },
        "required": ["location"]
    }
}
```